**Q: In my Java tool I'm about to write code that merges channel, workspace and default settings by hand. Can Claude Tag resolve that for me?**

The Claude Tag API (beta, Claude Enterprise organizations only) does the resolving. Every `GET` request that returns channels or workspaces takes the query parameter `include_inherited`, spelled `includeInherited` in Java and PHP and `IncludeInherited` in C# and Go. Set it to `true`, and `settings` in the JSON response holds the values that apply after inheritance. In such a response, `enabled` and `guest_policy` are never `null`.

Build in a retry. If the API can't read one of the levels while the parameter is `true`, it returns `503`, and the remedy is sending the request again.